**Support reply: a password inside a compacted conversation**

You asked about a conversation on Claude Opus 5.6, which has preserved thinking. A user pasted a password that you must delete, and the early turns have since been compacted.

Your compaction setup was right. With on-demand compaction the Claude API writes the summary, you put the compaction block it returns at the start of `messages`, and you remove the messages it covers. Under its conditions for kept thinking, the recent turns retain their reasoning. That benefit has to be given up here, because safety and privacy rank above valid thinking.

First, find every copy. Take the password out of any message that still has it and out of each message or summary that repeats it. If the compaction block holds it, delete the block and begin the conversation from a summary you write yourself.

Second, delete each `thinking` and `redacted_thinking` block that comes after the place where the password first appeared. Any of them can repeat it, and you can neither read nor edit what is inside, so there is no way to pick out clean ones. Had the password been in `system` or `tools`, every such block in the conversation would go.

You also asked whether sending `"drop_block"` would save that work. It would not. That value is an option when your own code has trimmed history and the kept thinking is merely invalid. It leaves the blocks in your stored history, though, and whatever they repeat stays there with them.

Once the blocks are deleted, send the next request as usual. The conversation carries on without that reasoning.